To "start clean," a sync job at a real estate company strips the team label from each claude.ai project on Friday and writes it back on Monday. Weekend spend keeps showing up unlabeled.

The clearing step causes this. In Claude Enterprise project tags (Admin API, beta), a tag is removed by setting its tag key to `null` in an update, which is `None` in the Python SDK:

```python
import anthropic

client = anthropic.Anthropic()

project_tags = client.beta.organization.apps.projects.tags.update(
    "claude_proj_01KGp4eZNug9ri4kE35RSppq",
    tags={"team": None},
)
```

The response lists the remaining tags. Any usage during the period without a value for that tag key stays untagged in reports, and setting the tag again doesn't repair it. If the tag key or the value is archived, the tag can't be set again. The job should send the new value directly and remove a tag only when it's meant to go.